An administrator who needs a new workspace on Claude Platform on AWS, or wants to change or archive an existing one, has three routes to pick from. The programmatic route is the Admin API. The other two are consoles: the AWS Console and the Claude Console. Of these consoles, the Claude Console carries a stated role condition, which is that the person must hold the Admin role.